**Q: Aren't MCP prompts limited to the tools of the server that supplied them? I assumed a travel server's prompt couldn't touch a weather server.**

That assumption is mistaken. In a multi-server Model Context Protocol (MCP) setup, the AI application exposes the tools from all its connected servers to the model. A prompt is an instruction template whose messages get added to the conversation, and the model can then call tools from whichever server fits the task.

Take a planner connected to a Travel Server, a Weather Server and a Calendar/Email Server. The Travel Server's "Plan a vacation" prompt says to check the weather for the travel dates, which can lead the model to call `checkWeather` on the Weather Server, alongside `searchFlights` and `searchHotels` on the Travel Server.